# Code review: a sentinel benchmark for the Claude API

A teammate submitted this Python SDK call as the "after" half of a cost test. It is meant to show that a sentinel string saves tokens on a corrupted claim record. `MEMO_SYSTEM` is the shared system prompt and `bad_input` is the unusable record.

```python
r = client.messages.create(
    model=MODEL,
    max_tokens=4096,
    system=MEMO_SYSTEM + "\n\nEmit <CANNOT_REVIEW> if the record is malformed.",
    messages=[{"role": "user", "content": bad_input}],
)
```

**Comment 1: the sentinel is never registered.** The prompt names the marker, but the request has no `stop_sequences` parameter, so the API has no string at which to halt generation. Catching and preventing runaway errors is one of the two jobs that stop sequences do well, the other being responses whose ending you know exactly. Add `stop_sequences=["<CANNOT_REVIEW>"]`.

**Comment 2: the variants should each start cold.** For a fair cost comparison, prepend a per-call nonce, a unique value such as `time.time_ns()`, to the system prompt of every variant. The Claude Cookbook cost optimization guide (August 2026) did this so that nothing but the prompt differed between calls.

**Suggested revision:**

```python
def memo_system(suffix=""):
    return f"(output demo {time.time_ns()})\n\n" + MEMO_SYSTEM + suffix

r = client.messages.create(
    model=MODEL,
    max_tokens=4096,
    stop_sequences=["<CANNOT_REVIEW>"],
    system=memo_system(
        "\n\nIf the claim record is malformed or unparseable, emit the literal "
        "token <CANNOT_REVIEW> immediately and stop."
    ),
    messages=[{"role": "user", "content": bad_input}],
)
```

**Comment 3: a reference point.** In that guide's run, on its default Opus model, the sentinel call produced 13 output tokens for $0.0564, against 2,890 tokens and $0.1281 for the call without one. The sentinel version was 56% cheaper.